**Q: I run a support team and I'm careful about access. If my agents use the Business API Inbox for WhatsApp plugin in Claude, whose permissions apply, and do the messages really go out?**

Each agent's own TimelinesAI permissions apply. The marketplace listing for the plugin, which IniTech Software (TimelinesAI) makes, states: "Every action runs under your TimelinesAI permissions." That wording takes in all of the plugin's actions, which include replying, sending approved templates, labeling, assigning and closing chats. The messages are real, and the listing warns about this directly: "Messages are real, so check them before sending." Your agents should therefore review each reply or template message in Claude before it is sent.